A developer at a helpdesk vendor tags old tickets in bulk with Claude. Each request mixes the ticket's text into its own copy of the category handbook, and only some requests mark anything as reusable. Few requests benefit from repeated content.

The tickets go through the Message Batches API, which processes requests asynchronously. It supports prompt caching, the reuse of prompt content marked with `cache_control`, and request structure affects how often the cache is hit. Two changes help. Every Message request in the batch should include identical `cache_control` blocks, and requests should share as much cached content as possible.

Here, every request gets this same `system` value, and the ticket moves to the user message:

```json
[
  {"type": "text", "text": "Tag each ticket using the handbook."},
  {
    "type": "text",
    "text": "<the category handbook>",
    "cache_control": {"type": "ephemeral"}
  }
]
```

Hits stay best-effort in batches, but they become more likely.